So that no feature counts as done by default, a project lists each one as a row whose `passes` value begins as `false`. For two features, the starting form looks like this:

```json
{ "feature-1": { "passes": false }, "feature-2": { "passes": false } }
```

It falls to the developer to create this file in their own project. The Default-FAIL contract in anthropics/cwc-long-running-agents, which demands evidence before anything passes, describes it as `test-results.json`.